A monthly digest for a nonprofit's board includes the line "Controls signed off by staff: 3 of 40". The developer counts a Claude security control as signed off when its sign-off object is present, and as ignored when the object is empty.

Both halves of that rule misread the `attestation` field in the Compliance API's Security posture results. The field holds the attestation that the response shows, even while it is not in effect. For example, a control can have the status `not_attested` and still carry an attestation whose `state` is `review_due`.

A `null` is not evidence of neglect either. The field is `null` while `status` is `descriptive`, `not_applicable` or `not_evaluated`, and in certain other cases, so it does not prove that nobody attested. The digest can report the attestations that the response shows, along with their `state`, without describing the remaining controls as ignored.